Memory stores in self-hosted Claude Managed Agents sandboxes (beta) follow a one-session-per-filesystem rule when a store is shared. A store always mounts at the same path under `/mnt/memory/`, so two sessions can't have it mounted on one filesystem at once. Sessions that share a store can still run side by side, provided each has a filesystem of its own. The sandbox-per-session pattern gives you that separation automatically, and a single host can run many of these sandboxes.